**Which address goes in `-base-url` for `cma-server-admin bootstrap`?**

*Self-hosted Claude Managed Agents, workers on a separate box. Localhost in `-base-url`, or something else?*

Something else. The `-base-url` flag of `cma-server-admin bootstrap`, the admin CLI command that creates an environment and its key, takes the address where your workers reach the server.

- For workers on the machine that runs the quickstart stack, pass `http://127.0.0.1:8400`.
- For workers on another machine, which is your case, pass the `https` address of the TLS proxy you put in front of the server.

The admin CLI itself calls the server at whatever address you pass. Run the command from a machine that can reach that address.